A product-catalog tagger for a furniture retailer now has an automated set of scored test cases. The developer also has six candidate savings for its Claude API calls and wonders whether to ship them together and check the score once.

With an eval in place, cost optimization becomes a hillclimb. The procedure is a loop: make one change, run it against the eval, then keep it or revert it before touching the next lever. A bundle of six would leave no way to tell which change moved quality.

The changes enter the loop in order, free wins such as prompt caching first and tradeoffs such as effort or model choice last. An eval validates only the traffic class it covers, so if the cases exercise the nightly tagging job alone, tradeoffs on the interactive path still need their own eval.